**Q: Video grid with each person's name under their video, `@zoom/videosdk-react`. How?**

The Zoom plugin's complete `@zoom/videosdk-react` example does this by mapping over the participants returned by `useSessionUsers()`, the hook that gives real-time access to everyone in the session. The mapping happens inside `VideoPlayerContainerComponent`, the required wrapper for video players. Each participant gets a `div` tile keyed by `participant.userId`. The tile holds a `VideoPlayerComponent`, which receives the participant through its `user` prop, followed by `participant.displayName`.

```tsx
const participants = useSessionUsers();

<VideoPlayerContainerComponent className="video-grid">
  {participants.map(participant => (
    <div key={participant.userId} className="video-tile">
      <VideoPlayerComponent user={participant} />
      <div className="participant-name">{participant.displayName}</div>
    </div>
  ))}
</VideoPlayerContainerComponent>
```

The key goes on the tile `div` because that is the element the map returns.